Noah has read Claude's first rundown of a company's quarter and still has a doubt. His spreadsheet assumes that margins keep expanding in a later year, and he can't remember whether the executives said anything to justify that.

A follow-up prompt in the same conversation checks one assumption against what management actually said on the earnings call:

```
is my FY28 gross margin too aggressive? what did they actually say about out-year margins on the call
```

"Out-year" refers to the later years of a forecast. The aim is to see whether management said anything that should move a specific cell. In Claude Cowork, where his model folder is attached and the transcript came through the S&P Global connector, Noah can also ask where the reported result landed against his forecast:

```
oh ok how does the actual number compare to what I had in my model?
```